Two organizations, Anthropic, PBC and Learning Commons, share the 2026 copyright on a skill that builds formative math checks for K-12 teachers. The license is identified by the SPDX identifier Apache-2.0, and anyone who needs the full terms will find them in the files named LICENSE and NOTICE. The skill covered by these terms is `k12-check-for-understanding`, published in Anthropic's GitHub repository anthropics/k12-teacher-skills.